**Exercises: cutting down a long Claude conversation**

Assume the Claude API and a model with preserved thinking, such as Claude Opus 5.6. A conversation holds thinking blocks T1 to T6 in order. T5 and T6 sit side by side in one assistant turn with no other block between them.

**1. Which omissions are valid: T1–T2, T3 alone, T5–T6, all six?**
All but T3 alone. A block records the one it was produced after, so removing T3 invalidates T4 onward. The oldest, the newest or all blocks may go, and Claude loses the reasoning in whatever is omitted.

**2. May T6 be omitted while T5 is sent?**
No. Adjacent thinking blocks within a turn are checked as a group, so both go or both stay.

**3. T1 was left out of an earlier request. Can it return?**
No. A block that is out remains out.

**4. The turn with T5 and T6 ends in a `tool_use` that is still open. What should happen to them?**
Send them back, so that Claude finishes the round with its reasoning.

**5. The goal is a shorter history in which recent turns keep their thinking. Which feature fits?**
On-demand compaction, in which the API writes the summary, subject to its conditions for kept thinking. The returned compaction block opens `messages`, and the summarized messages are removed.

**6. The application writes its own summary, or simply cuts old turns. What else is required?**
Remove the thinking from the kept turns, or send `"drop_block"`. Every further cut invalidates the kept turns' thinking once more, so make few cuts and make them large.

**7. Only old tool results are the problem. What then?**
Context editing clears them.